**My repo has AGENTS.md but no CLAUDE.md. Do I have to rename it?**

*We wrote an AGENTS.md for our coding agents. I was told Claude Code only looks at CLAUDE.md, so I assume I need to copy everything over.*

Usually you don't. `AGENTS.md` is a markdown file of project instructions written for AI coding agents. When a repository contains one and has no `CLAUDE.md` (the instruction file you write for Claude), Claude Code reads `AGENTS.md` as the project instructions.

Two conditions apply. Direct reading of `AGENTS.md` needs Claude Code v2.1.277 or later, so an older version won't pick it up directly. There are also some sessions in which Claude can't read `AGENTS.md`. For those, import `AGENTS.md` from a `CLAUDE.md` instead.